A product designer at a small startup has finished the screens for a new settings area, but every button, hint and warning still holds placeholder text. She wants help writing the words that users will read on screen.

The ux-copy skill covers this job. It belongs to the Design plugin in Anthropic's GitHub repository anthropics/knowledge-work-plugins, where it lives in the file `design/skills/ux-copy/SKILL.md`. UX copy is the text inside an interface, and the skill writes or reviews it for any interface context: microcopy, error messages, empty states and CTAs (calls to action).

Its argument is either the context to write for or the copy to review:

```
/ux-copy <context or copy to review>
```

For her settings screens she would type something like:

```
/ux-copy button labels and hints for an account settings page
```